**Which PHP method streams a Claude response?**

*Asked by a terse developer:* Anthropic PHP SDK. What's the streaming call, and what does it hand back?

*Answer:* The method is `$client->messages->createStream(...)`. You pass it named parameters, and it returns a stream of events that an ordinary `foreach` can walk through:

```php
$stream = $client->messages->createStream(
    model: 'claude-opus-5-6',
    maxTokens: 64000,
    messages: [
        ['role' => 'user', 'content' => 'Write a haiku'],
    ],
);

foreach ($stream as $event) {
    // handle each event here
}
```

Each `$event` is one piece of the response. The token limit is spelled `maxTokens` in camelCase, and `messages` is an array of `role` and `content` pairs. This named-parameter style works on SDK v0.5.0 or later; v0.4.0 and earlier reject it with `Unknown named parameter $model`.